**Q: The plugin catalog I see on claude.ai is just `claude-plugins-official` under another name, isn't it?**

They are separate things. The catalog on claude.ai is Anthropic's directory. Anthropic's marketplaces for Claude Code, such as `claude-plugins-official`, are catalogs that a repository defines in its `.claude-plugin/marketplace.json` file.

Plugins also reach Claude Code differently from each. One you add from the directory on claude.ai arrives through account sync, and `claude plugin list` shows such a plugin as `<plugin>@synced` under `Synced from claude.ai`. One from a marketplace is installed with the marketplace's name after `@`, as in `/plugin install commit-commands@claude-plugins-official`.